At Rajiv's company, developer tools are started through an in-house launcher program. As the IT administrator rolling out Claude Code, he can make the first launch go through it, but Claude Code also starts further copies of itself for background work, and he needs those to use the launcher too.

Claude Code 2.1.208 added `CLAUDE_CODE_PROCESS_WRAPPER` for this case. With it, agent view and the background service honor a corporate launcher by running every Claude Code self-spawn through a required wrapper executable. A self-spawn is a Claude Code process that Claude Code itself starts, and the wrapper executable is the program those starts must pass through.

Rajiv deploys version 2.1.208 or later and configures `CLAUDE_CODE_PROCESS_WRAPPER`, so that processes started by agent view and the background service go through the company's wrapper.